`data-consolidate`, the skill in Claude for Manufacturing that joins plant data and classifies keys that fail to match, narrows its scope in a connector-only run, when no export files are available. It tells Claude to join and classify only across the keys that exist on both sides of a connector. It adds a warning: "Do not invent MES-shaped mismatches because the MES file was never there." MES refers to the manufacturing execution system, whose data reaches the skill as an exported file.